Permission to write and edit files belongs to one of the three isolation tiers in Earnings Reviewer, Anthropic's managed-agent template in the `anthropics/financial-services` GitHub repository. That tier never handles the untrusted transcripts or press releases, and no connectors are attached to it. Equipped with `Read`, `Write` and `Edit`, it is marked in the template's README as the Write-holder and is named `note-writer`.